**Rereading earlier side answers in Claude Code**

From Claude Code v2.1.257 onward, you can page back through previous side question answers while the `/btw` overlay is open in the terminal. Some terminals don't pass along `Shift` when it is held with an arrow key, and in those the bracket keys `[` and `]` step through the answers. Cycling with `Tab` and `Shift+Tab` reaches the same set. Where the modifier is reported, older answers are on `Shift+Left` and the way back toward the current answer is `Shift+Right`.